**After threshold compaction fires, must I trim the history myself?**

*I'm using compaction at a token threshold on the Claude API. I assumed that once a summary shows up I have to detect it and delete everything older from my message list.*

That step isn't needed. With compaction at a token threshold, which is in beta, you append the response to your history as usual. The API drops whatever came before the compaction block, the block holding the summary Claude wrote on the server.

The timing is handled for you as well. You set a trigger with one parameter on your ordinary requests, and the Claude API decides to compact when input tokens reach that trigger. Swapping the block in yourself belongs to the other kind, compaction on demand.